At a publishing house, a help desk technician gets a confusing ticket. An editor must use the company login for Claude.ai, yet a developer with the same email domain signs in to the Claude Console without it.

The two sign-ins are reported separately. The Compliance API endpoint GET `/v1/compliance/organizations/{organization_id}/settings` returns `verified_domains`, the domains verified for the parent organization. Each entry has four fields:

```json
{
  "domain": "example.com",
  "idp_connection_ids": ["id"],
  "sso_claude_ai_enforced": true,
  "sso_console_enforced": false
}
```

`domain` is the verified domain name, and `idp_connection_ids` lists the identity provider (IdP) connections that it routes single sign-on to. `sso_claude_ai_enforced` says whether single sign-on is required to sign in to Claude.ai with an email address on that domain, and `sso_console_enforced` says the same for the Claude Console. The values above would match the ticket. The setting is returned only to API keys that are not restricted to a single organization.